**What does my Linux box need for a sandboxed `claude-security` scan? Ubuntu 24.04, x86-64.**

The sandbox that the Claude Security plugin's `claude-security` shell command runs in works only on Linux, and it has three requirements:

* Kernel 5.19 or later, on x86-64 or arm64
* Python 3.10 or later
* A user other than root

Your architecture qualifies, so check the kernel, the Python version, and your account. Because you're on Ubuntu 24.04, also add `--sudo`, which sets up the sandbox with `sudo`. That flag applies to Ubuntu 24.04 and later releases:

```bash
claude-security --provider anthropic --sudo
```

Here `anthropic` stands for a paid plan or the Anthropic API. If the machine misses any requirement, run the scan inside a Claude Code session instead.